`fromEnv()` in the Anthropic Java SDK v3 (Claude API version `2026-10-21`) defines the environment to include two system properties, `anthropic.apiKey` and `anthropic.authToken`. When it searches for a credential because none was set on the builder, an empty key or token counts as unset, whether it sits in an environment variable or in one of those properties. In v2, the method used the empty value as the key or token.